**Briefing for Channel Managers: Pausing, Scaling and Fixing Under the performance-report Skill**

*Subject:* guidance from the performance-report skill in Anthropic's Marketing plugin (repository anthropics/knowledge-work-plugins).

**Routine.** The skill's short-interval cadence asks for a daily check of paid campaigns for budget pacing, anomalies and disapproved ads. Once a week, channel performance is reviewed so that underperformers can be paused and winners scaled. On a bi-weekly basis, ad creative is refreshed and new variants go into testing.

**Warning for the weekly review.** What counts as an underperformer depends on the attribution model, the rule that assigns credit for a conversion. The skill cautions against optimizing a single channel in isolation on the basis of single-touch attribution. Display, social and PR build awareness, and they will always look bad when all credit goes to the last touch. Search and retargeting drive conversion, and they will always look bad when all credit goes to the first touch.

**Early-funnel fixes.** Low impressions or low reach signal an Awareness problem, which the skill addresses through budget, targeting, channel mix and creative format. Low click-through rate (CTR) or low engagement signals an Interest problem. Its levers are ad creative, headlines, content hooks and audience targeting, so the bi-weekly creative refresh touches one of them directly.

**End-of-funnel fixes.** Retention is the last stage in the skill's framework. It shows trouble as high churn and low repeat engagement. The levers listed for it differ from those of the early stages: onboarding, email nurture, product experience and support.